To make your Claude plan's messages go further when you ask Claude to analyze data in the Claude apps, collect everything relevant first and organize it before sending. A clear and complete message reduces the need for follow-ups. The best practice for research and analysis follows from this: provide all the relevant data together in one well-structured message.